Okta is an example of an identity provider that requires the redirect port to match exactly, while Entra ID accepts any loopback port. Claude Desktop on third-party (3P) picks a free port for each sign-in by default, which suits Entra ID. An exact-match provider needs a fixed port and a registered URI of `http://127.0.0.1:<port>/callback`, or `http://localhost:<port>/callback` when `redirectHost` is `localhost`. The fixed port is the integer `redirectPort` in `inferenceIdpOidc`, an object available since version 2.7032.0.